Before her research team adopts a new market data source for Claude, operations lead Hannah has to report how much ground it covers. She wants a count of its tools and a rough map of them.

The Claude marketplace listing for the LSEG Connector, from London Stock Exchange Group, names 20 tools. Grouped by what their names indicate, they include:

- Pricing: `fx_spot_price`, `fx_forward_price`, `bond_price`, `bond_future_price`
- Curves: `interest_rate_curve`, `credit_curve`, `inflation_curve`, `fx_forward_curve`
- Volatility surfaces: `fx_vol_surface`, `equity_vol_surface`
- Fixed income: `fixed_income_bond_reference`, `fixed_income_risk_analytics`, `yieldbook_scenario_calculation`
- Consensus: `qa_ibes_consensus`
- Macroeconomic: `qa_macroeconomic`
- Company fundamentals: `qa_company_fundamentals`
- Headlines: `insight_headlines`

The remaining three are `option_value`, `ir_swap` and `tscc_historical_pricing_summaries`. Hannah can put the figure of 20 in her report and compare these groups with the topics that her analysts follow.